To see pseudotime derived from RNA velocity across cells, the scvi-tools skill in Anthropic's bio-research plugin colors a UMAP by the value that the trained veloVI model produced. The scanpy call is `sc.pl.umap(adata, color="veloVI_latent_time", cmap="viridis")`, which reads the `veloVI_latent_time` column of `adata.obs`. The skill's veloVI reference calls this velocity-based pseudotime latent time.